`GET /v1/compliance/apps/chats/generated-files/{claude_gen_file_id}` is the Claude Compliance API endpoint titled "Get Claude-generated file metadata". It describes a generated file, meaning a file that the assistant created via tool use, and the file is identified by the `claude_gen_file_id` path parameter. The response holds metadata only. The file's bytes are not included, and they are downloaded from the sibling `/content` endpoint instead.

```
GET /v1/compliance/apps/chats/generated-files/{claude_gen_file_id}
```